**We've got cloud infrastructure definitions and a pile of container images alongside the app itself. Can the Snyk Security plugin for Claude look at either of those?**

It covers both, through two separate scanning types. According to the Snyk Security listing in the Claude marketplace, IaC scanning, short for Infrastructure as Code, finds security misconfigurations in cloud infrastructure. Container Security scanning checks container images for vulnerabilities. The two look for different things: misconfigurations in the first case and vulnerabilities in the second. Among the plugin's listed tools, `snyk_iac_scan` and `snyk_container_scan` carry the names of these two scanning types.